**I've cloned single-agent-loop-kit and I'm poking at the support-desk example. To see how the single-loop version stacks up against the original router setup, I just run both through the same eval and compare, right?**

Yes. From `examples/support-desk`, run the original system in `app/` (a router plus six subagents) as variant `baseline`, run the `single_loop/` app as variant `single`, then compare the two:

```bash
python3 evals/run_eval.py --variant baseline --reps 2            # skip if you ran it above
python3 evals/run_eval.py --variant single --app single_loop --reps 2
python3 ../../skill/scripts/compare.py .claude/hillclimb/support-desk baseline single
```

The first line can be skipped if you already ran the baseline earlier in the runbook. `--app single_loop` points the runner at the single-loop version, and both runs use `--reps 2`. Live runs spend real tokens: one pass over the nineteen tasks is around a hundred model calls.